# How to control OpenTelemetry export from Claude Code with the Enterprise Admin Console

These steps are for an admin whose developers will sign in to the organization from Claude Code (2.1.336 or later) in the terminal.

**1. Look at the collector field.** Open **Organization settings > Desktop 3P > Telemetry & updates**. When **OTLP endpoint** has a value, signed-in terminals also send OpenTelemetry data to that collector, together with what is selected under **Content capture**, such as prompts and responses. If the computer's managed settings (the Claude Code settings deployed to it) name a different collector, that collector stops receiving the data.

**2. Inform developers.** Claude Code starts this export without asking them.

**3. To leave terminals out, add one variable.** Go to **Organization settings > Products > Claude Code**, add this to the JSON, and click **Save changes**:

```json
{
  "env": {"CLAUDE_CODE_ENABLE_TELEMETRY": "0"}
}
```

The same entry also ends export to a collector that the computer's managed settings name.

**4. Check the effect on Claude Desktop.** From Claude Desktop 20.24353.0, Code sessions read some variables from this `env` block. If `otlpEndpoint` isn't set, Code sessions outside SSH and WSL follow `CLAUDE_CODE_ENABLE_TELEMETRY` and the `OTEL_LOG_` variables that you set to `0`. The exception is a computer whose managed settings set the same variable.

**5. Know which variables reach further.** In those same Claude Desktop versions, Code sessions follow `DISABLE_TELEMETRY`, `DO_NOT_TRACK`, `DISABLE_ERROR_REPORTING`, `CLAUDE_CODE_DISABLE_NONESSENTIAL_TRAFFIC`, and `CLAUDE_CODE_DISABLE_WEB_FETCH`. These five also hold in SSH and WSL sessions, unless a launcher on the host drops them. They hold as well beside managed settings that don't set `"parentSettingsBehavior"` to `"merge"`.